Language polish is the third check in ib-check-deck, the deck-review skill in Anthropic's Pitch Agent plugin. It starts from the premise that investment banking (IB) decks have a register, and it has Claude scan for anything that breaks it. The list covers casual phrasing such as "pretty good" or "a lot of", contractions, exclamation points, vague quantifiers without numbers, and inconsistent terminology for the same concept. Replacement patterns are kept in the file `references/ib-terminology.md`.